Messages to a team-chat deployment bot are terse: "Find out why staging is slow." Seeing prompts of a dozen words, its developer plans a tiny token allowance for `claude-opus-5-6`, scaled to prompt length.

Prompt length says little about spend under task budgets, the beta feature (header `task-budgets-2026-03-13`) that gives Claude an advisory token countdown for an agentic loop. What Claude generates is deducted too. Anthropic's example opens with a request of only about 20 input tokens, "Audit this repo for security issues and report findings." Claude's thinking and its `tool_use` block, the request to run a tool, took 5,000 tokens, moving a 100,000-token budget to about 95,000 before any tool had run.

Size `total` against the real length of the tasks, as in this Python setting:

```python
output_config = {"task_budget": {"type": "tokens", "total": 100000}}
```

A clearly insufficient budget can lead Claude to decline the task, shrink it aggressively, or stop with a partial result.